**`stop_details` in the Anthropic Ruby SDK beta types**

`stop_details` became a union in the beta types of the Anthropic Ruby SDK with version 2.25.0, dated 2026-12-22. A union holds one of several types, so a value in `stop_details` is not necessarily a refusal. Check its type first, and read a refusal's fields only after that check. Version 2.25.0 also added `schema_enforcement_failed` to the beta `stop_details` types.